**Q: Suppose my server is down for a few minutes while running the claude-quickstarts Daytona demo, and it misses some webhooks. I assume each webhook carries one session, so those sessions are lost for good?**

They are not lost. In the Daytona demo from anthropics/claude-quickstarts, the `session.status_run_started` webhook is only a wake-up signal. The pending work sits in the queue of the self-hosted environment, and `daytona_webhook.py`, the FastAPI app that receives the webhook, drains everything queued there on each delivery. It does not limit itself to the session that triggered the event.

A single delivery therefore recovers any that were missed. When the next one reaches your server, the app claims all the waiting sessions and gives each its Daytona sandbox.